**Q: What does a proper pre-production test look like for a customer-linked workspace, and is it different for AWS versus Google Cloud?**

The method is the same for both. Before any real traffic, send test requests through the linked Enterprise Frontier Safeguards (EFS) workspace on Claude Platform, each with the customer's user profile ID. With an Amazon S3 bucket, you're confirming that the attach took effect. With a Google Cloud Storage bucket, you're confirming that objects arrive, and the customer looks in their own folders.

The customer does the checking, since they hold the bucket. New objects can take a while to appear, so let them know in advance. An accepted request isn't enough proof, because an unlinked workspace accepts the customer's requests too.